**Configuration methods on the TypeScript `Query` object**

`setPermissionMode()`, `setModel()`, `setMaxThinkingTokens()`, `applyFlagSettings()` and `updateSettings()` change configuration through `Query`, the object returned by `query()` in the TypeScript Agent SDK. `setPermissionMode()`, `setModel()` and `applyFlagSettings()` work only in streaming input mode. `setMaxThinkingTokens()` is deprecated; use the `thinking` option. `updateSettings()` takes `'localSettings'` or `'userSettings'` as its source and requires SDK v0.3.257 or later.

```typescript
setPermissionMode(mode: PermissionMode): Promise<void>;
setModel(model?: string): Promise<void>;
setMaxThinkingTokens(maxThinkingTokens: number | null): Promise<void>;
updateSettings(
  source: 'localSettings' | 'userSettings',
  settings: Record<string, unknown>,
): Promise<void>;
```